A veterinary clinic's appointment-reminder service was copied from a colleague's project, and every request in it sends `model="claude-opus-5-6"`. The developer who inherited it had typed `my-claude-deployment` into the name field when deploying Claude Opus 5.6 in Microsoft Foundry, and now wonders which string belongs in the code.

The custom name does. A deployment is the model instance that the API calls, and in requests to Claude in Microsoft Foundry the `model` parameter carries that deployment's name. The colleague's code used the model ID because a deployment name defaults to the model ID unless someone customizes it. With the Anthropic Python SDK, the corrected call is:

```python
import os
from anthropic import AnthropicFoundry

client = AnthropicFoundry(
    api_key=os.environ.get("ANTHROPIC_FOUNDRY_API_KEY"),
    resource="example-resource",
)

message = client.messages.create(
    model="my-claude-deployment",
    max_tokens=1024,
    messages=[{"role": "user", "content": "Draft a vaccination reminder for a dog named Biscuit."}],
)
print(message.content)
```